A school librarian tracks loans, overdue books and purchases, and her records grow every term. Before moving them into a spreadsheet built by Claude, she wants to know whether it can summarize her data, narrow it down and handle the size.

Claude Sheets gained features for these tasks when it became generally available. Claude Sheets is the spreadsheet with tabs and formulas that Claude builds on request in any chat and that a team can keep editing with Claude. Anthropic's changelog announcement stated: "You also get pivot tables, filter views, more functions, and room for larger sheets."

Each addition matches one of her questions. She can use a pivot table to summarize loans, a filter view to look at overdue items, and the added functions in her formulas. The room for larger sheets speaks to records that keep growing.